**Q: I've built a few agent integrations and always wrestle with what to let the agent touch. Where did the Twilio Feature Factory draw that line?**

Twilio's Michael Carpenter drew it before writing any business logic for the Feature Factory, the development system he built with Claude Code. He summed it up to Anthropic as "CLI is for humans. MCP is for agents."

On the agent side, the project's MCP server, which wraps Twilio's APIs, reads logs, sends test messages, checks call status and validates configurations. It never invokes CLI commands. On the human side sits the Twilio CLI, the command-line tool that deploys functions, purchases phone numbers and manages infrastructure. Carpenter's reason for keeping those operations with people was that they cost money, change production state and are hard to reverse.